A documented way of grouping Model Context Protocol primitives (tools, resources, prompts, tasks) has been proposed in the Progressive Disclosure Working Group, with the explicit intent that it be a pattern and not a specification. Nobody has been named to champion the work yet. On the group's agenda, the proposal goes by the name "MCP Grouping Convention v0.1".